The Terraform setup file for a Google Cloud customer-owned bucket in Enterprise Frontier Safeguards (EFS, in beta) must stay with its Terraform state, including while you stop using the bucket. Without the file, Terraform plans to destroy everything that remains in the state. The `prevent_destroy` protection no longer stops that plan once the file is gone.